Repair orders, production queues and volunteer programs stand at one end of a range of processes, with sales and OKRs (objectives and key results) at the other. That whole span is what a Claude marketplace listing says can be set up in Fibery once a user describes how their company, team, shop or club works. The plugin making this claim on claude.com is called Fibery.